**I'm a developer, not an admin. My task is moving our team's bot from a legacy Claude workspace key to a service account key. What should my request to the admin say?**

Ask an organization admin to create the service account key, and tell them which workspace the old key belongs to, since the new key should be scoped to it unless the bot needs more than one workspace. If no suitable service account exists yet, add two more items: the admin creates it on the Service accounts page in the Claude Console (`platform.claude.com/keys/service-accounts`) and adds it to the workspace. Once you have the key, deploy it wherever the bot reads the old one.